Months after a user's Slack credential was retired, you might want to confirm that it once existed in that user's Claude Managed Agents (beta) vault. That check is possible only if the record was kept. A hard delete of a vault or credential removes the record along with everything else, and it cannot serve as evidence later. The operation that gets rid of the secret while preserving the record for auditing is archive.